`client.beta.sessions.events.list(session.id)` returns the full event history of a Claude Managed Agents session, which makes it the tool for filling gaps after a dropped stream. In TypeScript, open the stream first so it buffers server-side, read the history next, and consume the live stream last, deduplicating by event ID. `handle()` is your own event handler.

```ts
const seenEventIds = new Set<string>()
const stream = await client.beta.sessions.events.stream(session.id)

for await (const event of client.beta.sessions.events.list(session.id)) {
  if (!event.processed_at) continue
  seenEventIds.add(event.id)
  handle(event)
}
// then iterate `stream`, calling handle() only for IDs not in seenEventIds
```